A data analyst named Tomasz is counting how often Claude changes workbooks. He assumed that one approval label in the logs meant "an edit happened", but his total is far higher than colleagues remember.

His data comes from the custom OpenTelemetry collector for Claude for M365 (Excel, PowerPoint, Word, Outlook), available to Claude Enterprise and to direct-provider deployments on Amazon Bedrock, Google Cloud Vertex AI, Microsoft Foundry or an LLM gateway. The label is `tool.accept_decision` `deferred` on `agent.tool_execution` spans, and it does not indicate a change.

Six tools usually get `deferred` in both "Ask before edits" and "Accept all edits" mode, whether or not they change anything: `execute_office_js`, `store_blob`, `present_draft_email`, `present_draft_event`, `set_appointment_recurrence` and `update_writing_style`. A script that only reads is `deferred` too. In "Skip all permissions" mode the same six are usually recorded as `auto_accept`, so Tomasz should expect the value to shift with the permission mode.